**The handoff point when you connect a customer's bucket**

Partway through connecting a customer's bucket in the Claude Console, the work passes from you to the customer. They need material to run in their cloud, and one step of the dialog box displays it. Give them what appears there. For an Enterprise Frontier Safeguards (EFS) bucket on Google Cloud Storage, that step is named **Create in Google Cloud**. Its counterpart for an Amazon S3 bucket is **Create in AWS**.